Hundreds of calls in a veterinary clinic's PHP triage chatbot spell out their arguments by name when they build a message for Claude. The developer is about to adopt the PHP SDK for Claude API version `2026-10-21`, has heard that the single message class was split up, and expects to rewrite every call.

That rewrite is unnecessary. In this SDK, `MessageParam` is a union with one class for each role: `UserMessageParam`, `AssistantMessageParam`, and `SystemMessageParam`. The factory `MessageParam::with()` is still there, and so is its beta counterpart `BetaMessageParam::with()`. Each one looks at `role` and hands back the class that goes with it.

```php
// Same call before and after; it now returns a UserMessageParam
MessageParam::with(role: 'user', content: 'Hello, Claude');
```

The exemption covers named arguments only. Positional calls need attention, because `role` has become the first parameter.